**Q: We sell on Amazon and I've run Sponsored campaigns for years. How granular is the Amazon reporting in the Supermetrics plugin for Claude?**

The amazon-ads skill in the Supermetrics Ads & Marketing Analytics plugin handles Amazon Ads reporting through Supermetrics. Its Claude marketplace listing names three ad types: Sponsored Products, Sponsored Brands and Sponsored Display. For these it reports spend, sales, ACoS (advertising cost of sales) and ROAS (return on ad spend). Results break down by campaign, keyword, search term and ASIN, Amazon's product identifier. In addition to the advertising figures, the skill includes Seller Central sales.